**Waiting for grey text that never appears**

Leo, a computer science student, is used to editors that finish his line of code in grey text as he types. He opens a file in the Code tab of Claude Desktop, types half a function, pauses, and nothing appears. He searches the settings for a switch.

There is no such switch to find. The Code tab, which is Claude Code inside the Desktop app, doesn't offer inline, autocomplete-style code completions. It works through conversational prompts and explicit code changes.

Leo gets his function by asking for it in the prompt box, for example "finish the sorting function and add a test", and then reviewing the diff of what Claude changed. Desktop does make a different kind of suggestion: after Claude replies, it can suggest Leo's next prompt.